**What is the `planning-goals` skill in Anthropic's commerce-agents repo actually for?**

It is one of the shopping agent's skills in the GitHub repository anthropics/commerce-agents, stored at `shopping-agent/skills/planning-goals/SKILL.md`. The shopping agent is the one a business embeds in its app for customers. The skill applies when a customer wants a set of items planned toward a goal, such as an event, a trip or a project, and the request comes together only as several purchases with a structure between them. It also covers later changes to a plan the agent has already presented. A request for one product falls outside it: the skill's description says it is "Not needed for a single item, however carefully chosen."